**Output schemas and failure paths in MCP tools**

An output schema, once declared by a Model Context Protocol (MCP) tool, obliges that tool to return structured content that conforms to it. This affects how failures are reported: a bare text result won't do, and the failure path has to produce an error result. Error results are exempt from output schema validation. In the Ruby MCP SDK, the schema is declared with `output_schema` and an error result is a response built with `error: true`.